While wiring up a marina's berth-assignment tool, a developer put the store's ID first in every call, since that had worked for listing the agent's notes. The lines that read and edit a single note have their arguments in the wrong order.

In the Python SDK for Claude Managed Agents memory stores (public beta; persistent text files, with the `agent-memory-2026-07-22` header set automatically), the first argument depends on the call. `list` and `create` take the memory store ID as the first positional argument. `retrieve` and `update` take the memory ID first and receive the store ID through the `memory_store_id` keyword.

```python
client.beta.memory_stores.memories.list(store.id, path_prefix="/")
mem = client.beta.memory_stores.memories.create(
    store.id, path="/berths/a4.md", content="Shallow at low tide."
)

client.beta.memory_stores.memories.retrieve(mem.id, memory_store_id=store.id)
client.beta.memory_stores.memories.update(
    mem.id, memory_store_id=store.id, content="Dredged; normal depth."
)
```

Store IDs begin with `memstore_` and memory IDs with `mem_`.